Reps who want Claude to find their meetings automatically, rather than being asked for meeting details, need one extra connection when setting up the partner-built Common Room plugin (found in `anthropics/knowledge-work-plugins`). Automatic meeting lookup in call prep and in weekly briefings depends on a calendar MCP server. Setup does not require it, unlike the Common Room MCP server, which has to be connected and authenticated in Cowork settings.